Before Claude can reach Google Cloud resources through Claude Tag, check three things. Know the Google API hosts it will call, for example `storage.googleapis.com`. Confirm that you can grant IAM roles on the resources involved. Finally, confirm that you can create a place for Claude's identity tokens to be exchanged, in whichever project you like, even one that owns none of those resources. That place must be a workload identity pool with a provider; a workforce identity pool won't work for a Google Cloud identity connection.